A product manager at a logistics software firm is planning next quarter's work. Her company builds everything on Microsoft's cloud, and she wants to know whether her developers can now use Anthropic's models there as a released offering.

They can. Anthropic's changelog announced, in an entry titled "Claude in Microsoft Foundry is now generally available," that Claude models are generally available in Microsoft Foundry, hosted on Azure. The entry is filed under the API account type.

For her plan, she should note which models came first. The Azure-hosted offering started with Claude Opus 4.8 and Claude Haiku 4.5, both reached through the Messages API. Microsoft Foundry also has a second option, called hosted on Anthropic, which was previously the Foundry preview.